**Getting `The block is bound to a different conversation`, but it's the same conversation. I only edited the system prompt.**

*I thought rewriting the system prompt between Claude API turns was harmless.*

On a Claude model with preserved thinking, that edit is enough to trigger the error. It occurs when you send a thinking block, the content block that holds Claude's reasoning, back after changing the system prompt, the tools, or a message that comes before the block.

To continue the current conversation, drop the invalid thinking blocks from your request.

To prevent the error, append updates instead of editing what you already sent. Leave the system prompt, the tools and the earlier messages as they were, and add new information after them.